**Using Okta's built-in default authorization server, not one we created. What goes in `issuer_url` on the Anthropic federation issuer?**

Register `https://<your-domain>.okta.com/oauth2/default`. Okta authorization server issuer URLs follow the pattern `https://<your-domain>.okta.com/oauth2/<auth-server-id>`, and the built-in default server uses the path `/oauth2/default`. It counts as a custom authorization server, the kind that Claude API Workload Identity Federation requires.

You can also read the value from a token. For a service app using the `client_credentials` grant, Okta sets the access token's `iss` claim to the issuer URL of the authorization server, and that URL is what the Anthropic federation issuer needs. With a server you created yourself, the path ends in its ID:

```json
{
  "name": "okta-prod",
  "issuer_url": "https://acme.okta.com/oauth2/aus1a2b3c4d5e6f7g8h9",
  "jwks": { "type": "discovery" }
}
```